**Q: The latency formula says a smaller Claude model should speed up my task. Can I skip benchmarking and ship it?**

Don't skip it. The equation for Claude API task time is only first-order:

```
task time = calls × time to first token + output tokens ÷ output speed + everything else
```

Its use is ordering: it tells you which changes to try first by showing which term holds the most time. It doesn't deliver a verdict on whether a change helps. Some effects appear only when you measure. A smaller model can end up finishing the task later, and a prefetch can delay the first token. Time the current setup beside the change on the same tasks in the same run, and check with an eval that quality held.